**Q: I put `claude plugin prune` in an automated job. It prints a list of plugins and then removes none of them. What's missing?**

The `-y` flag. When either stdin or stdout isn't a TTY (an interactive terminal), Claude Code requires `-y` or `--yes` before `claude plugin prune` removes anything. Without it, the command prints the list of orphaned dependencies, meaning auto-installed plugins that no installed plugin needs anymore, along with this message:

```text
Not a TTY — run `claude plugin prune -y` to remove.
```

Nothing is deleted in that case. Change the job to run:

```bash
claude plugin prune -y
```

The condition covers stdout as well as stdin, so a non-TTY on either side triggers it.